**Which `stop_reason` means the data is usable?**

*Claude API, structured outputs. What value do I gate on?*

That depends on which feature produced the data. For JSON output, where the response follows a schema set in `output_config`, parse only when `stop_reason` is `end_turn`. For strict tool use (`strict: true` on a tool), parse the tool's input only when `stop_reason` is `tool_use`. Under any other stop reason, the output might not match your schema.

For JSON output in the Python SDK, given a `response` from `client.messages.create`, the gate looks like this:

```python
if response.stop_reason == "end_turn":
    texts = [block.text for block in response.content if block.type == "text"]
    data = json.loads(texts[-1])
else:
    print(f"No usable output: {response.stop_reason}")
```